**Q: I use Claude Code every day, but the Claude in Chrome extension isn't connecting to it. Which side should I fix first, the browser or Claude Code?**

Begin with the browser. When the Claude in Chrome extension won't connect to Claude Code, the first step is to restart or update the Chrome extension. That same first step applies if the extension won't connect to Claude Desktop.

Since your problem is with Claude Code, there's a second step on that side: restart or update Claude Code as well. The order, then, is the Chrome extension first and Claude Code after it.